Connecting to app.mrpeasy.com is the job of a component called Mrpeasy. Working with the data of a connected account, whether for a question, an analysis or a report, is what a component called mrpeasy-data is for. Together these two make up the listed contents of the MRPeasy plugin, Claude's read-only route into the MRPeasy manufacturing ERP.